An organization can route every page that Claude's web fetch retrieves in Claude Desktop on 3P through a remote MCP server of its choosing. Once it does, that server alone determines which destinations are reachable, because the sandbox and `allowedEgressHosts` place no limit on it. Exactly one managed server may hold this role, and giving it to more than one turns web fetch off. The role is assigned with the `replacesBuiltinTools` object in the server's `managedMcpServers` entry, where `get_page` below is an example tool name.

```json
"replacesBuiltinTools": { "WebFetch": "get_page" }
```